Yuki, an audio engineer new to meeting bots, gets chunks of sound from a Zoom call and wants to know how fast they were sampled, whether they are mono or stereo, how long each one is, and where the bytes sit.

According to the Linux transcription bot guide in the Zoom plugin (partner-built/zoom-plugin in anthropics/knowledge-work-plugins), the Zoom Meeting SDK delivers each chunk as an `AudioRawData` object, and four methods answer her questions. `GetSampleRate()` returns the sample rate, typically 32000 Hz. `GetChannelNum()` returns 1 for mono or 2 for stereo. `GetBufferLen()` gives the buffer length, and `GetBuffer()` returns a `char*` pointing to the audio data.

```cpp
uint32_t sample_rate = data->GetSampleRate();  // Typically 32000 Hz
uint32_t channels = data->GetChannelNum();     // 1 (mono) or 2 (stereo)
uint32_t buffer_len = data->GetBufferLen();
char* buffer = data->GetBuffer();
```

The guide calls 32000 Hz typical, and its example reads the rate from the object each time.